One item drops out of a stored attestation when the attesting person's account is deleted, and that item is the account itself. The remaining fields, such as the security control and the value, stay in Anthropic's storage, as does the written comment. If the Activity Feed separately recorded who attested, that entry survives the deletion too. This is how Security posture in claude.ai handles attestations whose author's account no longer exists.